Every quarter a product owner spends days rewriting a requirements document into a list of tasks that developers can pick up. A colleague who plans multi-team programs has a similar pile of preparation. Both wonder whether people in roles like theirs use AI tools at big firms.

Anthropic reported on November 9, 2026 that they did at JPMorganChase. Product teams there were using Claude to turn requirements directly into engineering backlogs, the ordered lists of work that engineers draw from. Other JPMorganChase teams used Claude Code for risk and controls assessments and for program planning. Anthropic presented these uses under the heading "Reaching product teams and advisors," saying that the people closest to the business were building with Claude too.